Rafael, a contractor setting up live meeting capture for an architecture firm, sees that Zoom sends his notification address a challenge containing a token. He needs to know what reply Zoom expects.

This is the `endpoint.url_validation` webhook event, and the Realtime Media Streams (RTMS) quickstart in the Zoom plugin for Claude shows the answer. The server takes `payload.plainToken`, computes an HMAC-SHA256 of it keyed with the webhook secret token (`ZOOM_SECRET_TOKEN`), and encodes the digest as hex. It returns JSON holding the original token and that digest:

```javascript
if (event === 'endpoint.url_validation') {
  const hash = crypto
    .createHmac('sha256', process.env.ZOOM_SECRET_TOKEN)
    .update(payload.plainToken)
    .digest('hex');
  return res.json({ plainToken: payload.plainToken, encryptedToken: hash });
}
```

Rafael checks that he keys the hash with the webhook token, found under Feature → Webhook, and that the two field names are exactly `plainToken` and `encryptedToken`.